Once a custom Claude skill's folder is finished, it has to be packaged for upload, and the layout matters. This arrangement, with loose files at the top level, is wrong:

```
my-skill.zip
└── (files directly in ZIP root)
```

Burying the skill folder inside another subfolder is also wrong. The correct package has one folder at its root, named to match the skill, with skill.md (the core instructions file) and resources/ inside it. For a skill called my-skill, that means zipping the my-skill/ folder to produce my-skill.zip.